A helpdesk product picks its summary boundary by counting messages. Sometimes the last summarized message and the first retained one both come from the customer, and the retained thinking from claude-haiku-5-5 stops being valid.

Claude API compaction (beta, header `compact-2026-09-04`) has a rule about this boundary on models with preserved thinking. The first kept message, the one right after the compaction block, needs a different role from the last summarized message. It also can't be a mid-conversation `role: "system"` message. In either case the API merges it into the last summarized message, which breaks a condition for the kept thinking.

One dependable way to choose the boundary is to compact exactly the `messages` of a request the app already sent. The developer saves that array and uses it for the compaction request. The kept turns then open with Claude's reply to that request.